An agency builds Claude-powered storefront assistants and gives each client its own workspace. Its plan is to create one trace export per workspace, all aimed at the agency's single observability account. With forty clients, the plan runs into a cap early.

A Claude organization can hold at most 10 telemetry destinations, the endpoints that receive OpenTelemetry spans, and disabled ones count toward that total. Disabling an unused destination frees no slot.

One destination can cover many workspaces, which fits this case. With the **Selected** or **All except** option, up to 1,000 workspaces can be picked for a destination. The **All** option covers every workspace in the organization, including those created later. The agency can therefore serve forty clients with one destination. An endpoint URL has its own ceiling of 2,048 characters, worth checking if the vendor's URL is long.